**A failing check after the pull request is open**

Marek, a backend developer, asked Claude to fix a date-parsing bug and then spent the afternoon refreshing GitHub, pasting each reviewer comment and failed check back to Claude by hand.

In a Cowork project, a thread, where Claude carries out a piece of the project's work, handles this itself. It follows the pull requests that it opened. When a reviewer comments, a check fails, or the pull request is merged or closed, Claude goes on with the work in that same thread.

This applies when the organization deploys Claude Desktop with its own model provider, has turned on the project coordinator, and has set up the GitHub connector. Claude Desktop has to be open. Marek should also look at the thread's permission mode, because Claude can push changes without asking him first if that mode lets it.